**`claude purge`**

`claude purge` is a Claude Code command that deletes data on the computer where it runs.

```
claude purge
```

Version 2.1.311, released October 26, 2026, changed what the command says about its scope. It was updated to state that it deletes data only on this computer and does not delete anything stored by Anthropic.